**Parsing `/v1/organizations/analytics/cost` and my totals look 100 times too high. What unit is `amount` in?**

It's in cents. In Anthropic's Usage and Cost Analytics API (beta), both `amount` and `list_amount` are decimal strings denominated in cents, so a value of `"1250"` means $12.50. Parse the string as a decimal number and divide by 100 to get dollars.

Make sure you're summing the field you intend. `amount` is the cost once discounts have been applied but before any credits are taken off. `list_amount` is the list price. Since `amount` doesn't reflect credits, it can differ from what you're finally billed, and the invoice is where billed amounts are found.